A new entry has appeared in Fatima's Claude account at the logistics company where she plans routes. A colleague from another depot shared a workflow with her, and she is tempted to switch it on at once because it came from inside the company.

The entry is a skill, a bundle that gives Claude specialized knowledge and workflows. One from a less-trusted source should be reviewed before it is enabled, and that includes a skill shared by a colleague.

Fatima begins by reading the files bundled in the skill to understand what it does. She looks closely at code dependencies and at bundled resources such as images or scripts. She also checks for instructions or code that direct Claude to connect to potentially untrusted external network sources.